Midway through describing her grant-research agent, a nonprofit-software founder asks which model it will run on and when that gets settled.

In launch-your-agent, Anthropic's Claude Code skill for building on Claude Managed Agents, the model pick happens at launch. The skill takes the newest Opus-class model, and from that point on Claude shows the full slug, the model's complete identifier.

The reasoning behind the default is quality first, with the skill noting that runs still cost cents. Her model and budget posture is captured during the interview's question Q8. The skill drops to a Sonnet-class model only if a founder explicitly wants cheaper or faster runs, and it uses `speed: fast` only if they ask about latency. If she raises neither, she gets the newest Opus-class model when the agent is launched.